`SyncPage` and `SyncPageCursor` are two page types that list methods return in the Anthropic Python SDK, each parameterized by the item type. `SyncPage` is the return type of `client.messages.batches.list` and `client.models.list`. `SyncPageCursor` is the return type of `client.files.list`, `client.skills.list` and `client.skills.versions.list`.

```python
client.messages.batches.list(**params)           # SyncPage[MessageBatch]
client.models.list(**params)                     # SyncPage[ModelInfo]
client.files.list(**params)                      # SyncPageCursor[FileMetadata]
client.skills.list(**params)                     # SyncPageCursor[Skill]
client.skills.versions.list(skill_id, **params)  # SyncPageCursor[SkillVersion]
```